The `.apiKey` auth mode belongs in development builds only. In Claude for Foundation Models, the beta Swift package for using Claude through Apple's Foundation Models framework, it accepts a Developer API key scoped to one workspace:

```swift
ClaudeLanguageModel(name: .sonnet5, auth: .apiKey("YOUR_API_KEY"))
```

The risk appears once the app ships: anyone can extract the embedded key and send requests that are billed to your account. Before release, move to App Attest (`.appAttest`), which needs no back end, or to a proxy you run (`.proxied`).